Rerunning setup alone won't give a Claude Enterprise MCP tunnel a new certificate authority (CA), since the setup component holds on to the CA it has stored. For deployments where you supplied no certificate, the stored CA has to be deleted before setup runs, and only once the tunnel has room for another. Ahead of the deletion, note the old fingerprint and have an Owner create a token under **Setup tokens**. The work happens in the cluster or on the first host.